**Turning days of channel scroll into one digest**

Status on a project often ends up spread across days of Slack messages. A single question in the project channel collects it: `@Claude where are we on the migration? What's blocked and on whom?` Drawing on channel history and on any connected trackers, Claude replies in the thread with a digest of what has moved, what is stuck, and who each blocker is waiting on. This is Claude Tag's one-time status update.